**Decision guide: matching a Zoom Meeting SDK React Native failure to its likely cause**

The preflight runbook for React Native in the partner-built Zoom plugin for Claude puts diagnosis near the end. Five confirmations come first, covering the integration surface, required credentials, lifecycle order, event/state handling, and cleanup and upgrade posture. Quick probes are next, then a fast decision tree, and the runbook closes with documentation checkpoints.

**Probe first.** Three questions show how far the app gets:

- Do initialization and authentication succeed before any attempt to join or start?
- Does the join/start flow complete once on the target platform, without stale state?
- Do the core media controls for audio, video and share respond to the expected events?

**Then match the symptom.** The decision tree has three branches.

*If you see 401 or signature errors,* look at the Meeting SDK signature that the backend generates. The runbook's suspects are the backend signature claims, time skew, and a mismatch in app credentials.

*If the UI loads but the user cannot join,* check what the app passes for the meeting. The runbook points to a wrong role, ZAK or password field, or to invalid meeting data. The ZAK is the credential used for host start flows.

*If events behave randomly,* inspect the listeners, meaning the handlers subscribed to SDK events. They may have been attached multiple times, or detached too early.